**`state` other than `in_force` or `null`: shown but ignored in the rating**

When `state` in a Claude Compliance API Security posture `attestation` is neither `in_force` nor `null`, the attestation is listed yet out of effect. The control's `status` and `rating` are then the ones it would have with no attestation: `not_attested` for a manual control that can be attested, or the check's own result for an automatic one. Only kinds of attestation that the response shows while in effect are listed this way. A kind that it leaves out remains `null` after lapsing.